**Is there a plugin that lets Claude work with a library of videos, such as searching them or pulling data out of them?**

Yes. Cloudglue is a plugin listed in the Claude marketplace for working with video collections. Its maker is Aviary Inc., and it relies on Cloudglue's video understanding platform. The listing names three things users can do with it: analyze video collections, search them, and extract structured data from them. In the listing's own words, the plugin is there to "Analyze, search, and extract structured data from video collections using Cloudglue's video understanding platform." The marketplace page for Cloudglue has an "Add to Claude" button.